**Q: Our `CLAUDE.md` has grown to several hundred lines. I figured more context can't hurt, since Claude just skips whatever isn't relevant. True?**

That assumption is mistaken. `CLAUDE.md` is the project instructions file that Claude Code loads into every session, so each line takes a little of Claude's attention on every task, whether or not it applies. A paragraph about deploys is present even during an unrelated bug fix.

The file works best when it's short, and Claude Code's memory guide recommends staying under 200 lines. Length has a practical cost too: in a file that has grown long enough, an instruction can get lost and Claude may keep missing it. To trim yours, keep only what Claude couldn't work out from the code itself.